**I manage accounts that hold a bit of everything, not only funds. Am I right that BlackRock Advisor Center for Claude handles just ETFs and mutual funds?**

No, the range is wider. According to its listing in the Claude marketplace, the BlackRock Advisor Center connector lets financial advisors explore changes across six kinds of investment: ETFs, mutual funds, individual bonds, SMAs, model portfolios, and alternatives. The listing also says that an advisor can review a portfolio, see what drives its risk, and evaluate concentration and cost. One suggested prompt covers the whole range: "Show me ETFs, mutual funds, individual bonds, SMAs, model portfolios, or alternatives I could evaluate for this portfolio".